**Q: We run research queries where the agent has to collect a whole list of answers, not just one. Is there any data on whether Claude's dynamic filtering helps with that kind of search?**

A: The relevant benchmark is DeepsearchQA, whose queries have many correct answers that must all be found by web search, scored by an F1 score balancing precision and recall. In Anthropic's evaluation published February 17, 2026, dynamic filtering lifted the F1 score from 52.6% to 59.4% for Claude Sonnet 4.6 and from 69.8% to 77.3% for Claude Opus 4.6. Dynamic filtering means that Claude writes and runs code to filter search results before they enter its context. Anthropic ran the comparison with no other tools enabled.